An operations director writes for two readerships, the board each quarter and colleagues each month, and wonders whether to keep everything in one AI workspace. Alice Fong of Anthropic's corporate finance and strategy team does not. As she described in May 2026, she keeps separate Claude Cowork projects for separate audiences: one for Anthropic's monthly financial review and another for the board deck. Her reason is that the two have different tone and conventions, so the memory held in each project differs as well, and Claude generates content accordingly. Following her pattern, the director would set up one project per audience and let each build its own memory.